Two sets of three triage runs on Claude Sonnet 5 scored the same (17, 16, and 16 of 20 issues) but cost $0.70 and $0.56 per run, a 20% difference. Both had a public GitHub MCP server attached via the MCP connector, and neither included a tool search tool. In the costlier set, every run made 3 or 4 calls to the server's `issue_read` tool. The cheaper set made no calls to the server's tools, and it was the one where Anthropic had deferred the server's toolset.